The `/metrics-review` command reviews product metrics. It comes with Product Management, a plugin listed in the Claude marketplace on claude.com that is described as covering the full product management workflow. Tracking product metrics is one activity in that workflow. Other commands in the same plugin include `/write-spec` for product requirements documents and `/roadmap-update` for roadmap planning.